An inventory service that speaks the Model Context Protocol (MCP) and is visible only to machines on your network can still supply tools to a Claude Managed Agents (beta) agent. The route is to reverse who connects: the worker in your self-hosted sandbox acts as the MCP client, and each server tool is declared as a custom tool. This reversal is needed because the built-in option, the MCP connector, makes its connections from Anthropic's side and requires an HTTP endpoint reachable by Anthropic, whether exposed directly or via an MCP tunnel.